A museum's communications assistant notices that Thursday's exhibition teaser never appeared online. He needs to know why, and he also wants to see what is still lined up and what was left unfinished before his manager asks.

With the JuzPost - Social Media Scheduler plugin added to Claude, the command for this is:

```
/queue
```

It shows the JuzPost queue, which covers posts in three states: scheduled, failed and draft. For any failure, it also gives the reason. If the teaser failed, it appears among the failed posts with an explanation of what went wrong. The scheduled posts tell him what is still due to go out, and the drafts account for the unfinished items. `/queue` is one of the plugin's two commands; the other, `/post`, drafts and schedules a single post.